**Glossary: money and capacity terms for Claude Models on Google Cloud (Anthropic managed)**

These entries describe the offering in which Anthropic runs the Claude API and customers reach it through a Google Cloud project.

**Claude Consumption Unit.** The unit in which Anthropic reports metered usage to Google Cloud. One unit equals $0.01 USD, so 35,000 units are $350. Billing goes through Google Cloud Marketplace, the charges show up on the Google Cloud bill, and Anthropic issues no invoice of its own.

**Context window.** A per-model size limit. The sizes match those on the Claude API.

**Monthly spend limit.** The Claude Console setting that restricts spend for the entire organization. Before anyone sets it, the field displays the usage tier's cap, or **No limit set** when the tier has no cap.

**Ramp limit.** A cap on how fast the Anthropic organization's token usage on a model can increase. It applies in addition to rate limits.

**Rate limit.** A throughput limit that Anthropic manages for this offering.

**Spend commitment.** A commitment held with Google Cloud. Claude usage on this offering counts toward it in the same manner as other Google Cloud Marketplace purchases.

**Workspace limit.** A spend limit on a single workspace, set in the Claude Console. Any workspace can have one except the Default Workspace.